A "Create New Task" form that let users give tasks a Category and Due Date appeared in one of two task managers that Anthropic had Claude build for its November 12, 2025 article "Improving frontend design through Skills." The other version worked but was very minimal. A whiteboard app showed a similar gap: one attempt was very basic, while the second was cleaner, had more features, and allowed drawing different shapes and text. In both cases the fuller version was made with the web-artifacts-builder skill.